A leading indicator, its lead time and a trigger that reaches a named person make up one part of a review offered through the Claude marketplace. The listing's wording is "the leading indicator with its lead time and a trigger that reaches a named person." A user receives this review by asking to have the Lookout take a look, using the plugin What If the Lookout Built This from Lex at SigmaStudioz.